**Rejecting a tool call, and porting that code between SDKs**

To refuse a pending tool call in Claude Managed Agents (beta), send back the call's event ID with a verdict of `"deny"`; a verdict of `"allow"` approves it. Here is the refusal as a Python SDK event, where `event.id` is the tool call's ID:

```python
{"type": "user.tool_confirmation", "tool_use_id": event.id, "result": "deny"}
```

When moving this to C# or Go, write `ToolUseID` and `Result`. PHP names the ID `toolUseID`, and Java names it `toolUseId`. In every language, the event carrying the verdict is `user.tool_confirmation`.